The Notion connector in the Claude marketplace lists five tools for skills:

```
notion-get-enabled-skills
notion-update-enabled-skills
notion-convert-page-to-skill
notion-upload-skill
notion-download-skill
```

According to the listing, skills are one of two things, along with memories, that users can store in Notion so that their agents follow their preferences and ways of working.